**Q: Our staff plan events over several days through our MCP server. It works within one chat, but when someone opens a new conversation, Claude no longer has the event's ID. Is the event gone?**

The event is still saved on your MCP (Model Context Protocol) server. What's missing is the handle, the ID that `create_event` returned, in a result like this:

```json
{"event_id": "7106843b-7d69-4e36-a6c6-1a29a8ff2e0b"}
```

That result stays in the conversation where the tool was called, and Claude reads the `event_id` from there for later calls such as `add_room`. A new conversation doesn't contain it.

To close the gap, add a tool that lists the signed-in person's events and their IDs. Claude can then find the right `event_id` in the new conversation and continue working on the same event.